# Selection Criteria: How Lotte Homeshopping Judged Its AI Assistant Stack

When Lotte Homeshopping, a Korean home shopping operator, picked the technology for its partner assistant Moni, it chose Claude deployed through the messaging platform Sendbird. Anthropic's case study names three strengths behind that decision. Each can be framed as a question the solution had to answer.

**1. Is it accurate enough for quality assurance (QA)?** Reviewing documentation and product specifications calls for a high level of judgment and accuracy. Oh Ju-young of Lotte Homeshopping said, "Claude gives us the accuracy and judgment our QA demands." The case study does not specify a Claude model version.

**2. Can it manage access?** The solution handled partner access controls while ensuring complete data validation for each product, which was a critical requirement of the company's security framework. Oh Ju-young added that Sendbird differed from other AI services in shipping with features such as two-factor authentication and message filtering by default, so the service could meet the high security standards required by a large enterprise.

**3. Will it scale?** The platform offered clear pathways for expanding AI services as the implementation grew across departments.

The third criterion matches the company's stated plans. Oh Ju-young said Lotte Homeshopping was turning AI from a support tool into the primary engine of its quality systems. Oh forecast that what started in QA would soon enhance everything from broadcast production to customer service.